**I assumed `drop_block_probe.py` strips every secret before it replays a request. Does that cover my MCP server's token?**

It does not. The probe replays captured requests against the Claude API to test preserved thinking, the check that binds each `thinking` block to the system prompt, tools and messages before it on models such as Claude Sonnet 5.5. An MCP server's `authorization_token` lives in the request body, and the probe sends it just as your harness sent it, because the MCP connector's tools are part of what the check compares.

Plan for this before recording. Use a test-scoped token while capturing, and rotate that token afterwards. The `x-api-key` and `Authorization` headers are a different case: they never go into a capture.